**Q: I keep getting uneven results from AI tools and can't tell when to rely on them. Does Anthropic have anything that teaches this in general terms?**

Yes. AI Fluency is a collection on Claude Academy built around exactly that problem. It teaches three things: what AI is good at, where it breaks down, and how to work with it effectively. The collection opens with a "Start here" group, continues with material on understanding how AI behaves, and also has a set of courses and tutorials for people who teach or facilitate. If your results vary and you want to know why, the AI Fluency collection is the place on Claude Academy to begin.